Google Business Profile by Markifact, a plugin in the Claude marketplace on claude.com, includes reporting alongside its editing features. Its listing says that Markifact's Google Business Profile MCP reports on three measures: calls, directions and views. The figures are given per location, so each location on a Google Business Profile has its own calls, directions and views reported in Claude.